**I'm writing a host for MCP Apps. What security requirements is a conforming host meant to meet, and can I just declare that I do?**

The MCP Apps Working Group's success criteria name four groups of documented requirements that conforming hosts implement: sandboxing, permissions, content security policy, and auditability. The criterion also says how this gets checked, which is verification by the conformance suite, so a self-declaration is not what it describes.

Note that the group's charter (initial version 2026-05-21) lists its conformance workstream as In Progress. MCP Apps is the official Model Context Protocol extension for interactive user interfaces, and its specification is in the `modelcontextprotocol/ext-apps` GitHub repository.